**UMAP plots are nice, but my PI wants numbers. What does the bio-research plugin's scvi-tools skill use to score an integration across sequencing technologies?**

Its sysVI batch-correction reference, in anthropics/knowledge-work-plugins, uses the `Benchmarker` class from scib-metrics. You give it the integrated AnnData object, name the `system` column (the technology label) as the batch key, name `cell_type` as the label key, and list the embedding to evaluate, here `X_integrated`, where the model's latent representation is stored. Calling `bm.benchmark()` then runs the scoring.

```python
from scib_metrics.benchmark import Benchmarker

bm = Benchmarker(
    adata,
    batch_key="system",
    label_key="cell_type",
    embedding_obsm_keys=["X_integrated"]
)

bm.benchmark()
```